**What exactly goes in `tools` to let Claude click around on Bedrock?**

*A hobbyist automating form entry:* I know Claude can operate screens and web pages, but I don't know the official names or which Amazon Bedrock API to call.

**Answer:** The features are called the computer use toolset and the browser use toolset. On the `bedrock-runtime` endpoint, both are available through the InvokeModel API. Enable one by adding an entry to the request's `tools` array with the matching type:

- Browser use: `browser_toolset_20260801`
- Computer use: `computer_toolset_20260801`

Only select models support them on `bedrock-runtime`, so confirm yours first. One check covers both, because the two toolsets work on the same models: a model that accepts the browser toolset accepts the computer toolset too.